An agent that can operate software, apply a team's expertise, and hand back finished files needs several pieces working together. According to Anthropic, developers get those pieces from a set of Claude Platform features that reached general availability in one announcement: computer use, the Skills API, and the Files API. That release also added a tool for agents working in web applications, called the browser use tool, as a new part of computer use.